**Our Enterprise Frontier Safeguards bucket has worked for a while, with roles named like `anthropic-efs-ingest`. I see that new setups get seven roles. Should I upgrade by applying that Terraform file on top?**

No. If your customer-owned storage setup on Amazon S3 already passed **Test setup** in the Claude Console and its IAM roles have fixed names such as `anthropic-efs-ingest`, don't change it. Leave its storage destination alone too.

Applying a seven-role file inside that setup's Terraform folder is destructive: the apply removes the fixed-name roles, and Anthropic loses its access to your bucket. The seven-role file, whose roles are named `anthropic-efs-<RoleDigest>-<ending>` with a 20-character `RoleDigest` specific to the setup, is what you run for a new bucket. Enterprise Frontier Safeguards is in beta.